A storage administrator tidying up an Amazon S3 account might want to drop a lifecycle rule that looks unnecessary, or to expire objects sooner with an extra rule. Neither is safe on a customer-held bucket for Enterprise Frontier Safeguards (EFS) on Claude Platform. A bucket missing any required rule, or carrying an added expiry rule, fails "Test setup" (the Claude Console's check of the bucket) or a subsequent check. The rules to preserve unchanged are those that the Terraform setup file declares in `aws_s3_bucket_lifecycle_configuration.retention`.